The platform team at an online retailer stores its Slack assistant's add-ons in a config file and pushes the file on every deploy. Colleagues complain that things they added by hand keep disappearing.

The cause is Update Bundle Plugins in the Claude Tag API (beta, limited to Claude Enterprise organizations). It removes every plugin missing from the request to a Bundle, the set of access attached to Slack channels or workspaces, and a removed plugin can't always be added back.

The list can drift between deploys. A person may edit it in claude.ai, and read-only mode doesn't stop that. Someone may also connect a credential, after which claude.ai adds Anthropic's plugin for some services. The fix is to call Get Bundle Plugins first, merge in the plugins added since the last request, and then send the combined list.